**Q: I'm the admin for our company's Claude Enterprise org. Is there a way to make sure people can only use it from our own networks, and not from any random connection?**

A: Yes, the feature you want is IP allowlisting, which is offered only on Claude Enterprise plans. It lets Enterprise administrators control which IP addresses can access Claude through their organization. Once it's in place, requests can be made only from network locations that you have approved, which gives your organization an additional layer of security. One exception to plan for: artifacts shared outside your organization aren't limited by the allowlist.